Two lists land on a document controller's desk, one showing `4471-B` and the other `4471-B Rev 2`. He needs the rows to line up without losing track of the version. The data-consolidate skill in Anthropic's Claude for Manufacturing plugin treats this as Class 4, revision suffix mismatch: the part is the same, but one system tracks revision on the identifier and the other does not. It is detected at rung 5 of the normalization ladder (the skill's numbered key-matching steps), when a match appears once the suffix is stripped. The proposed fix is to strip and match, preserve the stripped revision in its own column, and report that revision data existed on one side only. The revision is never discarded. Routings (operation lists) are the exception: a routing revision mismatch gets no automatic fix.